"Can I just put my agent script in the same container as Chromium?" asks a developer whose tool checks restaurant menus online for a delivery app. She uses the beta browser toolset in the Claude Python SDK with `claude-opus-5-5`.

The script belongs outside the browser's container, because the code that calls the Claude API holds the API key and the conversation. Moving it has a consequence. The tool runner, which runs the agentic loop, and `tool_result` (`toolResult` in the TypeScript SDK) both execute the toolset in that script's process. The browser then no longer shares a filesystem with the toolset, so she has to treat it as a remote browser. In practice, the SDK's shipped path checks look at the script's filesystem and do not protect the browser's own files.